`CREATE DATABASE <database>_restored OWNER <role>;` sets up the target for a Kubernetes backup test of self-hosted Claude Managed Agents. A database administrator runs it while connected to the `postgres` database. Next, `age` decrypts the backup and pipes it into `pg_restore`, whose major version must match the database server's:

```bash
age -d -i cma-backup.agekey cma_server-<old-version>.dump.age \
  | PGSSLMODE=require pg_restore -d '<connection-string-for-restored-database>' --no-owner --exit-on-error
```

Replace the two file names with your backup key and backup paths, and set the connection string's database to `<database>_restored`. Never start a server on that database.